**Smallest working Rust program that sends Claude a message?**

This one uses the Claude API Rust SDK (the beta `anthropic` crate) with `tokio`:

```rust
use anthropic::Client;
use anthropic::types::messages::{MessageCreateParams, MessageParam};

#[tokio::main]
async fn main() -> anthropic::Result<()> {
    let client = Client::from_env()?;

    let params = MessageCreateParams::new(
        "claude-opus-5-6",
        [MessageParam::user("What is the capital of France?")],
        16000, // max_tokens
    );
    let message = client.messages().create(&params).await?;
    println!("{}", message.text());
    Ok(())
}
```

`MessageCreateParams::new` takes three positional arguments, in this order: the model, the messages and `max_tokens`. Here they are `claude-opus-5-6`, one user message and 16000. The call `client.messages().create(&params)` sends the request and must be awaited, and `message.text()` gives you the reply's text to print.